**Getting credentials to manage service accounts in a workspace**

Listing, creating, getting, updating or deleting service account workspace members through the Claude API cannot be done with an Admin API key. There are two ways to obtain a credential that works. One is a workload identity federation (WIF) rule; the other is logging in with the `ant` command:

```
ant auth login --scope org:admin
```

Either route supplies what all five endpoints require, which is an OAuth access token with the `org:admin` scope.